# Decision guide: where to look for a Claude Code plugin

Claude Code plugins are listed in marketplaces, and Anthropic's marketplaces can be searched in four ways. The right one depends on what you know and what you want to see.

| Your situation | Where to look |
|---|---|
| You want to browse from a session | `/plugin`, **Discover** tab |
| You know the plugin's name | `/plugin install <name>` |
| You want install counts | claude.com/marketplace/plugins |
| You want the raw catalog | `.claude-plugin/marketplace.json` on GitHub |

**Browsing.** Run `/plugin` in an interactive session. The **Discover** tab shows the plugins from your marketplaces, and you can search it.

**By name.** `/plugin install <name>` checks the name against your marketplaces. A match opens the plugin's details in the `/plugin` panel. With no match, Claude Code prints `Plugin "<name>" not found in any marketplace`.

**On the web.** Claude Marketplace, at claude.com/marketplace/plugins, lets you search the full catalog in a browser. It displays install counts and labels some plugins **Anthropic verified**.

**On GitHub.** A repository defines its marketplace in `.claude-plugin/marketplace.json`. Opening that file, for instance in `anthropics/claude-plugins-official`, shows the catalog itself.

One more catalog is easy to confuse with these. Anthropic's directory is the catalog on claude.ai, and it is separate from Anthropic's marketplaces. When you add a plugin from the directory on claude.ai, account sync carries it to Claude Code.